**I'm new to administering Claude Code. How do I give everyone in the company the same CLAUDE.md instructions? And is `claudeMdExcludes` related?**

The two keys both concern CLAUDE.md instruction files, but they pull in opposite directions. `claudeMd` adds: it injects organization-wide CLAUDE.md instructions. It works only in managed settings, meaning the settings your organization deploys, so a developer's user, project or local file is not a place for it.

`claudeMdExcludes` subtracts: it skips specific CLAUDE.md files when Claude Code loads memory. That key is allowed in any settings file, including `~/.claude/settings.json`, `.claude/settings.json`, `.claude/settings.local.json` and managed settings. For company-wide instructions, deploy `claudeMd`. To keep a particular file from loading, use `claudeMdExcludes`.